**Internal use** is one of two answers that Anthropic's Verification Portal offers when it asks what a cloud account is used for. It covers assistants, coding help, or data analysis for you or your team. The question can appear while you link an AWS account or a Google Cloud project, and the alternative answer is **Customer use**.